**Q: What does the Claude for Government service learn about how our Claude Desktop installs are set up? Can it read our config profile values?**

For each user, the service notes three things about the installation: the Claude Desktop app version, the operating system, and the installer type. It logs counts of these per organization, which lets Anthropic see which organizations an update could affect. Separately, for any configuration profile settings the app reports, it counts the setting names. The values of those settings are not counted, so the service tallies which settings are in use rather than what you set them to.